# How Claude fits into finance work

Finance teams spend much of their time gathering numbers, explaining them, and getting them reviewed, often on a fixed cycle. Claude supports four kinds of output here. It writes reports and commentary from the team's own figures, such as variance commentary, a board update, or a budget summary, delivered as a doc, slides, or a dashboard. It produces drafts that a reviewer can edit directly or comment on to ask Claude for a change. It follows templates and rules the team has stored, such as a reporting template or an account mapping. It also handles recurring items like a post-close flash report or a weekly cash summary, saved as a skill or run on a schedule.

Three building blocks make this work.

**Connectors** give Claude access to a tool the team already uses, so it can look up numbers without anyone exporting and uploading them. Claude acts through the user's account in each tool and has the same access that person has. The ledger is connected first, followed by wherever workbooks and templates are stored.

**The Finance plugin** brings ready methods for variance analysis, reconciliation, journal entries, and other close tasks, available before anyone writes instructions. Each method is a skill, meaning a written procedure Claude follows for one task. After the plugin is added, typing / and a skill's name runs it in any chat, and the plugin can be customized to match the team's process.

**Projects** keep reusable files and instructions together, and every chat started in a project draws on them. A new one is made from Projects by clicking New project, naming it, and clicking Create project. If a Project coordinator switch appears, it has to be off for the project to be shared with the team.